`BetaToolUseBlock` and `ToolUseBlock` are the Anthropic Python SDK types that identify tool requests within `response.content`. A traditional tool calling loop for the Claude API iterates over the content, keeps blocks of either type, and reads `block.name`, `block.input` and `block.id`. The name selects a function from `tool_functions`, a dict that maps tool names to Python functions, and the input is unpacked as keyword arguments.

```python
for block in response.content:
    if isinstance(block, (BetaToolUseBlock, ToolUseBlock)):
        tool_name = block.name
        tool_input = block.input
        tool_use_id = block.id
        result = tool_functions[tool_name](**tool_input)
```